**The conclusion of the run1-toml difference report**

The run1-toml difference report in Anthropic's code-migration-kit-with-claude-code repository concluded that the migration rulebook's weakness was silence, not wrong rules. A SILENCE is a question that the rulebook and inventory left unanswered, and the report counted 8 distinct ones during the TypeScript port of toml 0.10.2's `encoder.py`. Two of them, float formatting and index semantics, let observable parity defects into Translation A, the port that followed the rulebook. The report closed with a queue of 10 proposed amendments to the rulebook and inventory.